**Q: I want Claude Managed Agents sessions running on our own machines. How does that work, and what separates `docker/` from `docker-memory/`?**

The `self-hosted-sandboxes/` quickstart in Anthropic's claude-quickstarts repository runs sessions on hardware you control. A self-hosted environment is a work queue. A host process polls it with the environment key and starts one short-lived Docker container for each session it claims.

`docker/` is the all-CLI baseline. `docker-memory/` runs the Python SDK worker inside the container, so each session mounts a memory store at `/mnt/memory` and syncs it back. That variant also keeps the environment key out of the containers by using a per-session token.